Claude Models on Google Cloud (Anthropic managed) uses the cloud provider's IAM to control access to workspaces. An IAM role on this platform applies to every workspace in the Google Cloud project. As a result, workspaces that share one project do not limit who can read, use or manage their resources, which a developer must account for before relying on workspaces to separate tenants' custom Agent Skills.